**My Claude Code channel doesn't check who messages it. Turning on permission relay is harmless, right? It's only yes/no replies.**

No, leave it off until your channel authenticates the sender. Permission relay forwards Claude Code's tool approval prompts, such as `Bash`, `Write` and `Edit` calls, to your channel, and a yes or no reply decides whether that call runs. Anyone who can reply through the channel can therefore approve or deny tool use in your session.

The `claude/channel/permission` capability should be declared only by a channel that verifies who sent each message, for example with an allowlist check at the top of the inbound handler:

```ts
if (!allowed.has(message.from.id)) return  // gate on sender first
```

Claude Code channels are in research preview, and Team and Enterprise organizations must explicitly enable them.